`amazon-seller-central` is a skill in Windsor.ai for E-commerce, a plugin listed in the Claude marketplace. It analyzes Amazon Seller Central sales and updates listings through Windsor.ai. Its description says to use it when the user asks about Amazon sales, orders, units, revenue, sessions or conversion by ASIN or SKU (two kinds of product identifier), or about inventory.